**Standing responsibility in Claude Tag**

A standing responsibility in Claude Tag is a job handed to Claude in a channel. It goes beyond replying to one message at a time. Claude does not wait for someone to ask; it works toward a larger goal on its own, decides what needs doing, and acts on it over days or weeks.